**Analytics chat in Claude: what it is and how it answers**

Analytics chat is a Claude feature for asking plain-language questions about your organization's usage of Claude. Where you would otherwise click through dashboard tabs or export data, you type a question such as "Break down spend by model." Claude runs the right query against your organization's data and replies with a chart and a short summary of what it found.

The feature is available on the Enterprise plan. It has no separate permission: access requires the same permissions as the rest of the analytics dashboard. If you can already see the All activity view under Analytics, you can use analytics chat.

A question starts either as text that you type or as one of the suggested prompts, shown as chips below the input box. Claude matches the question to the closest supported query and runs that query against the organization's pre-aggregated usage data. The reply has two parts. The first is a chart, table, or stat card rendered directly in the conversation, which you can expand, drill into, and export. The second is a brief written summary that calls out the key trend or numbers. For a new user, selecting a chip is the fastest way to see what is available.

The numbers are not real-time. Analytics chat reads from tables that are refreshed daily and typically lag by one to two days. Each result shows a date, and that date reflects the most recent data available. A lag of more than two days is a reason to contact Support.